**What's the one situation that justifies a self-hosted sandbox?**

For Claude Managed Agents, which is in beta, the deciding condition is that the agent's tools must run on infrastructure you control. If that describes your case, choose a self-hosted sandbox. If it doesn't, Anthropic recommends the cloud sandbox.

The sandbox is where the agent's tools run, and the choice settles who secures it. With a cloud environment that job is Anthropic's. With self-hosting it becomes yours: you handle isolation and hardening, and you limit the sandbox's traffic in your own firewall. Self-hosted sandboxes also can't use environment variable credentials, and your firewall doesn't limit the web tools, because those run on Anthropic's servers.